**Q: Are there setups where Anthropic's published Claude Managed Agents prices aren't the ones I should use?**

Two cases stand out. The first is Amazon Bedrock: there, AWS bills Claude Managed Agents usage, and the Managed Agents rates on Anthropic's pricing page don't apply. A forecast for Bedrock shouldn't be built from those rates.

The second is self-hosted Claude Managed Agents. To get pricing for it, contact your Anthropic account team.

Claude Platform on AWS is different from Bedrock despite the similar setting. On that platform, a session's token and runtime charges, the two dimensions on which Claude Managed Agents is billed, convert to Claude Consumption Units at the standard rate.